To create a Claude Managed Agents (beta) agent in Java with both web tools disabled, add one disabled config for `web_fetch` and another for `web_search` to the agent toolset. The toolset builder is `BetaManagedAgentsAgentToolset20260401Params.builder()`. Fetching is governed by `BetaManagedAgentsWebFetchToolConfigParams`, and searching by `BetaManagedAgentsWebSearchToolConfigParams`.

```java
var agent = client.beta().agents().create(AgentCreateParams.builder()
    .name("Coding Assistant")
    .model(BetaManagedAgentsModel.of("claude-opus-5-6"))
    .addTool(BetaManagedAgentsAgentToolset20260401Params.builder()
        .addConfig(BetaManagedAgentsWebFetchToolConfigParams.builder().enabled(false).build())
        .addConfig(BetaManagedAgentsWebSearchToolConfigParams.builder().enabled(false).build())
        .build())
    .build());
```